**Design note: why `drop_block` is temporary in our Claude Fable 5.2 agent**

*Context.* Our background agent runs on Claude Fable 5.2 through the Claude API. The model has preserved thinking: every `thinking` block is tied by its `signature` to the system prompt, tools and messages that preceded it. Our harness uses rolling truncation, so replayed blocks stop matching. With the check enforced and no option set, each such request returns a 400 error, which is the default behavior.

*Proposal considered.* Opt in to `drop_block` permanently. The API then discards thinking blocks that no longer match and lets the request proceed. The argument in favor was price, since dropped blocks are not billed.

*Why we rejected it as a permanent setting.*

1. The failure becomes invisible. A 400 error shows up immediately, whereas a drop loses the reasoning after the edit point without failing anything. The truncation that caused the mismatch is still there.
2. Unbilled does not mean free. Claude Fable 5.2 re-creates reasoning that it can no longer read, and that can raise output tokens. The saving on dropped blocks has to be weighed against this possible increase.
3. The Claude Fable 5.2 migration guide itself describes dropping as a stopgap.

*Decision.* We send `drop_block` only as an interim measure, and we measure the drops while it is on. The count is kept per conversation (did it break, and at which turn), because one stale block fails again on every later request that replays it and a per-request count overstates the damage. The intended end state is simple compaction, done synchronously, which is the recommended shape for recurring causes such as rolling truncation.